`RecordingManager` is an example class in the Zoom plugin's cloud recording guide for the Zoom Video SDK for Web. Its `init()` method gets the recording client, stores the initial status and registers event listeners:

```javascript
init() {
  this.recordingClient = this.client.getRecordingClient();
  this.currentStatus = this.recordingClient.getCloudRecordingStatus();
  this.setupEventListeners();
}
```

On `recording-change`, the class updates `currentStatus` with `payload.state` and calls `onStatusChange` if it is set. When `individual-recording-change` arrives with the state 'Ask', it calls `onConsentRequired` if that callback is set.